**When the picture travels inside the request body**

Code that holds an image's raw bytes can put the picture itself into a Claude Messages API request. The bytes are first encoded as a base64 string, which goes in a field called `data`. The format is declared beside it in `media_type`: a .jpg file gets `image/jpeg`, and the other supported values are `image/png`, `image/gif` and `image/webp`. A third field, `"type": "base64"`, labels the delivery method. Here `encoded` is the base64 string, in Python:

```python
source = {"type": "base64", "media_type": "image/jpeg", "data": encoded}
block = {"type": "image", "source": source}
```

Together these fields form the `base64` source type.